`path` means different things in Claude Code's `file` and `directory` marketplace sources, two types that say where a plugin marketplace's `marketplace.json` is found. For `file`, `path` is the marketplace file itself. Claude Code reads it in place and treats the directory two levels up as the marketplace root, so keep the file at `<root>/.claude-plugin/marketplace.json`. For `directory`, `path` is the marketplace root, meaning the directory that contains `.claude-plugin/marketplace.json`.

```json
{ "source": "directory", "path": "/opt/your-marketplace" }
```